A small game studio hears that changing conversation history can now invalidate Claude's earlier reasoning. Its programmers use Claude Code, its writers use claude.ai, and a bug-triage bot runs on the Claude Agent SDK. The lead asks what needs rework.

The concern is the prefix check, which models with preserved thinking (Claude Opus 5.6, for example) run to confirm that `system`, `tools`, and earlier messages didn't change after a thinking block was produced. Nothing needs to change when Claude Code, claude.ai, or Claude Managed Agents manages the conversation history, which covers the programmers and writers. The Claude Agent SDK is covered on one condition: it manages the history, and the system prompt given to it stays the same. The lead should confirm that the triage bot's prompt is fixed. Code that calls no model with preserved thinking is also unaffected.